**Q: I usually open an AI tool and start typing before I've really worked out what I want. Does Claude Academy's AI Fluency course have a name for the step I'm skipping?**

Yes, it is called Problem Awareness. In the AI Fluency Framework Foundations course, it is one of the three components of Delegation, the competency of deciding which work you do and which work AI does. Problem Awareness means having a clear grasp of your goals and of the nature of the work required to achieve them, and having it before you involve AI. If you were planning a meeting, for instance, you would first get clear on what the meeting should accomplish and what preparing it involves. The other two components are Platform Awareness and Task Delegation.